**Case study: finding when a batch workload ran**

An analytics team in a Claude Console organization saw a tall bar for January 15, 2025 in its weekly token chart and wanted to know which hours produced it. The chart was fed by `/v1/organizations/usage_report/messages`, the usage endpoint of the legacy Usage and Cost API. (A team starting fresh should use the Usage and Cost Analytics API, in beta.)

The chart used `bucket_width=1d`. A bucket is the fixed interval that usage is summed over, and daily buckets suit weekly or monthly reports. They default to 7 and stop at 31. A pattern inside one day calls for `1h`, whose default of 24 buckets matches a full day and whose ceiling is 168.

Next the team chose filters. The endpoint can both filter and group on seven dimensions: API key, workspace, model, service tier, context window, data residency, and speed. Their suspect was batch traffic on `claude-opus-5-6`, so they fixed three of the seven, namely model, service tier, and context window:

```bash
curl "https://api.anthropic.com/v1/organizations/usage_report/messages?\
starting_at=2025-01-15T00:00:00Z&\
ending_at=2025-01-15T23:59:59Z&\
models[]=claude-opus-5-6&\
service_tiers[]=batch&\
context_window[]=0-200k&\
bucket_width=1h" \
  -H "anthropic-version: 2026-10-21" \
  -H "x-api-key: $ANTHROPIC_ADMIN_KEY"
```

The key in that cURL call is an Admin API key, since the endpoint requires Admin API credentials.

The hourly view pointed to a single busy hour. For a closer look the team narrowed the timestamps to that hour and switched to `bucket_width=1m`, the width intended for minute-level analysis. Minute buckets default to 60 and allow at most 1,440.